**An entire novel on a single URL**

Pub-quiz hosts paste links into a trivia generator, and one of them links to a classic novel published as one enormous webpage. A handful of questions ends up costing a huge number of input tokens.

Claude's web fetch tool has a parameter for this, `max_content_tokens`, which limits how much fetched content is included in the context. Text that exceeds the value is truncated by the tool. In the Messages API `tools` array:

```json
{
  "type": "web_fetch_20250910",
  "name": "web_fetch",
  "max_content_tokens": 20000
}
```

The limit is approximate, so the actual number of input tokens can differ by a small amount, and a budget check should allow some margin. It applies to text content only. A novel linked as a PDF is binary content and is not covered.